The organization-wide Claude Code JSON in the Enterprise Admin Console applies its hooks on macOS, Linux, and Windows alike (Claude Code 2.1.336 or later). That's a problem when the program that a hook runs sits at a different path on each operating system. In that case, an organization that has a parent organization should move the hook into the policy of a group whose developers all work on the matching system.